**When a Claude project's knowledge base nears the context limit**

Up to 10x more capacity becomes available to a classic Claude project once its uploaded knowledge gets close to context limits, with response quality maintained, provided the user is on a paid plan (Pro, Max, Ultra, Team, or Enterprise). The user doesn't switch anything on, because Claude makes the change by itself. The mechanism behind this scaling is Retrieval Augmented Generation, or RAG mode.